One difference separates the opening events of a scheduled deployment from those of a session in Claude Managed Agents (beta). Both use a field named `initial_events`, but the deployment's version takes an extra event type that the session's version does not. The extra type leaves the basic rule unchanged, since each cron-fired run still has to be started by a `user.define_outcome` or a `user.message`. The type that only deployments accept is `system.message`.